The Scribe skill in the partner-built Zoom plugin (anthropics/knowledge-work-plugins) flags what it calls credential naming drift. By its account, Zoom's AI Services docs currently use inconsistent labels: `API key` / `API secret`, `SDK key` / `SDK secret`, and `Build platform credentials`. For implementation, the skill treats all of these as one thing, the Build-platform JWT issuer/secret pair that signs requests to the Zoom Scribe API. It also advises verifying the exact labels in the current portal UI before shipping.